**A `400` about `effort-2025-11-24` that keeps coming back**

Claude Code v2.1.310 or later normally recovers when an upstream `400` starts with `Unexpected value(s)` and lists `effort-2025-11-24` for the `anthropic-beta` header: it resends without the value. A developer who still sees that error on request after request may have configured the value by hand, in which case it stays on each request. Gateway operators should have that person delete the entry from the `ANTHROPIC_BETAS` variable.